**How a prompt swells without saying more**

No single harmless-looking sentence seems worth objecting to, which is how a prompt fills with them over many rounds of eval hill-climbing, the cycle of changing a Claude-powered app and re-scoring it on a fixed eval. The countermeasure is to review each proposed change before it is applied and delete any line that is a platitude, merely repeats default behavior, or gives nothing to act on ("think step by step" and "be careful" are typical). Done every round without exception, this review is the de-fluff pass.